An escape-room design studio notices something odd: long puzzle-planning conversations sometimes continue without the reasoning from earlier turns, yet the logs show only successful requests. The tool lets staff change models midway, and it also loads conversations from a freelancer's separate account.

With Claude Fable 5.2 and Claude Mythos 5.2, both habits can drop earlier reasoning with no error. First, some model switches discard the conversation's reasoning, and going back to Claude Fable 5.1 is one of them. Second, thinking blocks, which carry the model's reasoning, are account-bound. They work only in the account that produced them or in an account linked to it. If any other account sends one, the API drops the block before the model receives it, and the request succeeds.

Before moving a conversation to or from either model, the studio's developer should check which switches keep the reasoning.